**Q: I'd love to point Claude Code at one of my files and get docs back. Is there a sample command for that, and what would the docs cover?**

There is one called `/document` in the plugin-dev plugin's command-development skill (anthropics/claude-plugins-official). It is stored as `.claude/commands/document.md`, has `argument-hint: [source-file]`, and is run like `/document src/api/users.ts`.

The command tells Claude to include four parts. The overview gives purpose and responsibility, main functionality and dependencies. API documentation lists function or method signatures, parameters and return values with types, and exceptions or errors thrown. Usage examples show basic usage, common patterns and edge cases. Implementation notes cover algorithm complexity, performance considerations and known limitations. The closing instruction is "Format as Markdown suitable for project documentation."